**Q: I administer a Hostinger VPS. My understanding is that the Hostinger Connector plugin can show me metrics but can't touch the firewall. True?**

That understates it. For Hostinger VPS servers, the Hostinger Connector plugin lets Claude control firewalls and snapshots as well as monitoring. Viewing metrics is one part of it, and the listing offers "show VPS metrics for the last 24 hours" as a sample prompt, but firewall control and snapshot control are named right alongside monitoring. VPS is one of the service areas the plugin covers, and the aim is to let you operate VPS servers from Claude Code without leaving your coding environment.